**Q: My agent's memory folder is filling up with stale little files. Should I have been telling Claude to tidy up from the start?**

Not by default. The tool description for the Claude API memory tool (`memory_20250818`) already instructs Claude to keep the memory directory organized, so repeating it is unnecessary. Since you are seeing clutter anyway, you can reinforce the point by adding this note to your prompt:

```text
Note: when editing your memory folder, always try to keep its content up-to-date, coherent and organized. You can rename or delete files that are no longer relevant. Do not create new files unless necessary.
```

The note asks for current and coherent content, permits cleanup of outdated files, and discourages new ones. Your handler runs the `rename` and `delete` commands that this cleanup relies on.